What happens after your loop body returns depends on one question: did you modify the message history? If you did, the next step uses your state unchanged and nothing is appended automatically. If you didn't, tool calls in the response cause the assistant message and tool results to be added before another round, and an absence of tool calls exits the loop. That check is the fourth step of an iteration of the Claude SDK tool runner (beta). It comes after the request to the Messages API, the yield of the response, and your loop body.